**Setting up a role with all of an Owner's admin permissions**

Chidi, the Primary Owner at a nonprofit, wants a small operations team to have the administrative reach of an Owner while staying under group-based rules. He has been looking for a single switch rather than raising admin areas one by one.

Claude Enterprise plans provide one: Owner access (beta), a permission that gives a custom role all the admin permissions of an Owner, though not of a Primary Owner. To enable it:

1. Go to Organization settings > Roles.
2. Open the role to edit, or click "Add role."
3. On the Permissions tab, turn on Owner access.
4. Click "Save role."

Owners, Primary Owners, and custom roles with Identity & Access set to "Can manage" can turn it on. It reaches only users whose role is "Custom" and who are in a group assigned to the role.